Jeff Rubin, Senior Vice President and Chief Digital Officer at Syracuse University, addressed AI cheating in Anthropic's customer Q&A on the university's Claude rollout. He argued that a plain written assignment, such as "write me a paper on this aspect of World War II," is "begging for people to use AI to answer it." Rubin added that he did not mean this as a criticism. His answer to the concern was that faculty have to be shown how to change assessment in the age of AI.